A services agreement, term sheet or covenant package can arrive with "NDA" as its label, and such a document should not pass quietly through ordinary NDA triage. Whenever obligations beyond confidentiality appear, the rating becomes YELLOW automatically, whatever the confidentiality terms themselves look like; the extra provisions are called out and the document goes to an attorney. This rule is the scope check that the `nda-review` skill of Anthropic's claude-for-legal commercial-legal plugin has Claude apply ahead of the NDA-specific review.